A department chair has noticed that worksheets produced with AI sometimes ask eighth graders to do easier thinking than the grade calls for. She wants a systematic way to catch that slide before the materials reach classrooms.

The Rigor bucket, marked `R`, in the rubrics of Anthropic's k12-teacher-skills repository is built for it. Rigor is one of four buckets in the P/R/O/M framework, with Pedagogy, Output/Formatting and Model Scaffolding. Its criteria evaluate whether an output maintains grade-level cognitive demand and are designed to catch any downward drift in the intellectual work students are asked to do.

The bucket includes three specific checks. Grade-level access for all students bars simplifying below the standard without a scaffold that preserves the core challenge. Critical thinking demanded requires a task beyond producing a correct answer. Student agency requires at least one open-ended or reflective prompt in student-facing materials.